# Five misconceptions about prompt caching on the Claude API

**"Better marker placement will fix a low hit rate."** Caching is a prefix match, and `cache_control` breakpoints cannot rescue a prefix that keeps changing. Architecture comes first: a frozen system prompt, the same tools and model throughout a conversation, and side calls (forks) that reuse the parent's exact prefix.

**"Adding `cache_control` never hurts."** Writing to the cache carries a premium. When the first 1K tokens differ on each request, no prefix can be reused, so the premium is paid and no read ever follows. Such prompts should carry no marker.

**"Each mode needs its own tools."** Swapping the tool set invalidates the entire cache. Keep one set, and either provide a tool with which Claude records the mode transition or state the mode in message content.

**"Without the `clear_at` beta, old reminders have to be deleted."** The beta `mid-conversation-system-clear-at-2026-08-21` offers system messages that render for one turn, but a loop without it has an alternative. It puts the reminder in a `text` block following the `tool_result` blocks of the same user message and keeps the earlier copies. On Claude Sonnet 5.5, neither form should follow every tool result, because that model can ignore them.

**"An effort message can be moved freely because it is accepted anywhere."** Per-message effort (beta `mid-conversation-output-config-2026-07-01`, on supported models and platforms) is a `role: "system"` message with `content: []` and `output_config: {effort: ...}`. By itself it is exempt from the placement rules for mid-conversation system messages. It should still be added after all content already sent and then left where it is. Beside a system message that has content, it loses the exemption, and both messages must satisfy the rules.